**Batch processing: storage requirement and availability**

Claude's Batch API, at `/v1/messages/batches`, requires async storage and keeps data for 29 days. It is rated "No" for zero data retention (Legacy ZDR and Enterprise Frontier Safeguards ZDR, in beta) and "No" for HIPAA readiness. Availability can be restricted as well: for some organizations, the API refuses new batches under EFS ZDR or when Anthropic Human Review is off. Where a batch is accepted, its data sits outside a ZDR arrangement and follows the 29-day policy.